Jonas runs infrastructure for a small game studio and blocked downloads by adding one line to his Claude Code settings. A week later he saw a command beginning with `/usr/bin/curl` in a session and asked why his block had not caught it.

His rule in `permissions.deny` looked like this:

```json
{
  "permissions": {
    "deny": ["Bash(curl *)"]
  }
}
```

In Claude Code, a `Bash` deny rule is compared with the command as Claude writes it. `Bash(curl *)` blocks a command written as `curl` followed by arguments. It doesn't stop `/usr/bin/curl`, which calls the program by its full path, and it doesn't stop `sh -c 'curl …'`, which wraps the call in another shell. Jonas should read the rule as a match on how a command is written, and not assume that it keeps the `curl` program from running under another spelling.